The owner of an online outdoor gear store notices that many visitors don't have a complaint; they want help choosing what to buy. She asks whether a support tool could act more like a shop assistant, or whether that calls for a different product.

At the time of Anthropic's case study on Chatbase, the company was working in that direction. Chatbase, a customer support platform that uses Claude, was expanding into Shopify integrations for e-commerce customers so that its AI agents could serve as shopping assistants. The case study presented this as a demonstration that the platform adapts to different business needs through simple instruction changes. It described the Shopify work as an expansion under way, so the owner should read it as a report of that period.